**Q: I noticed "Continue with Claude" mentioned for connectors. What triggers it, and is it on by default?**

It's off by default. "Continue with Claude" belongs to Sign in with Claude (beta), and the dialog box stays off for your listing until you ask Anthropic to turn it on. Once on, it appears in Claude when someone adds your connector from its listing or from a suggestion in a chat. Your connector's authorization server, the component that handles its login, then signs the person in with Claude and creates their account. They come back to Claude with the connector connected. Some people never see the dialog box, such as members of Claude Enterprise organizations and people on the Claude mobile apps.